**What not to cache and what not to modify**

A setting saved by yesterday's run may be wrong today, because an owner can flip it whenever they choose. For that reason, code using the Claude Admin API's project tags beta doesn't keep a tag key's `allow_any_value` between runs. Trimming, reformatting or reading meaning into an identifier is the other thing to avoid: a project ID is opaque, and it goes back to the API exactly as it is.